**Presenter's script: a short live demo of Claude token counting**

*Setup.* Open a git repository that has an uncommitted edit to `CLAUDE.md`. Every step uses the Claude API's `count_tokens` endpoint with `claude-opus-5-6`, the model this project uses for inference.

*Scene one, the terminal.* Run the `ant` command-line tool:

```sh
ant messages count-tokens --model claude-opus-5-6 \
  --message '{role: user, content: "@./CLAUDE.md"}' \
  --transform input_tokens -r
```

Point at the `@` inside `--message`. Say that an `@` followed by a path has the CLI count the tokens of that file, a job that Python code does with `open("CLAUDE.md").read()`.

*Scene two, an aside for TypeScript developers.* Show the Anthropic TypeScript SDK call, `await client.messages.countTokens({model, messages})`. Mention that the method name switches to camelCase while the result field stays `.input_tokens`.

*Scene three, the comparison.* Ask the room how to learn what the edit changed. Explain that the endpoint is stateless, so it does not remember the earlier count. The old and new texts are counted separately and one number is subtracted from the other. Run the Anthropic Python SDK version:

```python
from anthropic import Anthropic
import subprocess

client = Anthropic()
def count(text: str) -> int:
    return client.messages.count_tokens(
        model="claude-opus-5-6",
        messages=[{"role": "user", "content": text}],
    ).input_tokens

before = subprocess.check_output(["git", "show", "HEAD:CLAUDE.md"], text=True)
after = open("CLAUDE.md").read()
print(count(after) - count(before))
```

Walk through the last three lines: `subprocess.check_output` pulls the committed file out of git as text, `open` loads the working copy, and the `count` helper runs once for each before the difference is printed.